For a conference booth demo, front-end developer Ilya wants visitors to speak into a laptop and watch text appear on a web page every few seconds.

The partner-built Zoom plugin for Claude covers this in its `scribe` skill as the browser microphone incremental transcript, for pages that show updates without switching to RTMS, the route for truly live media stream ingestion. The browser captures microphone audio with `MediaRecorder` and flushes one chunk every 5 seconds. The backend accepts each chunk as a normal Zoom Scribe fast-mode upload through the async wrapper. The frontend polls by request ID and appends the transcript chunks in order.

The skill warns that this is pseudo-streaming over repeated file uploads, best kept as a lightweight demo or constrained fallback. Ilya's booth demo fits within that limit.